# Worked example: creating, running and pausing a deployment in Go

This example uses the beta deployment services of the Anthropic Go SDK (anthropic-sdk-go). A deployment is an `anthropic.BetaManagedAgentsDeployment`, and a run of it is a different object, an `anthropic.BetaManagedAgentsDeploymentRun`. The code assumes an SDK `client`, a `ctx`, known IDs and populated params variables.

Creation comes first and needs no ID. `New` takes a `BetaDeploymentNewParams` and sends POST /v1/deployments. Afterwards, `Get` (with `BetaDeploymentGetParams`) and `Update` (with `BetaDeploymentUpdateParams`) address /v1/deployments/{deployment_id} with GET and POST. Each of the three hands back `*anthropic.BetaManagedAgentsDeployment`, so one variable serves them all.

```go
dep, err := client.Beta.Deployments.New(ctx, newParams)
dep, err = client.Beta.Deployments.Update(ctx, deploymentID, updateParams)
dep, err = client.Beta.Deployments.Get(ctx, deploymentID, getParams)
```

Running it needs a second variable. `Run` takes a `BetaDeploymentRunParams`, posts to /v1/deployments/{deployment_id}/run, and returns the run instead of the deployment.

```go
run, err := client.Beta.Deployments.Run(ctx, deploymentID, runParams)
```

To look at that run later, move to `client.Beta.DeploymentRuns`, a separate service with just two methods. `Get` takes a run ID and a `BetaDeploymentRunGetParams` and reads GET /v1/deployment_runs/{deployment_run_id}. `List` takes only a `BetaDeploymentRunListParams`, reads GET /v1/deployment_runs, and returns a `*pagination.PageCursor` of runs.

```go
run, err = client.Beta.DeploymentRuns.Get(ctx, deploymentRunID, runGetParams)
runs, err := client.Beta.DeploymentRuns.List(ctx, runListParams)
```

Pausing and unpausing return to the deployment type. `Pause` uses `BetaDeploymentPauseParams` and posts to /v1/deployments/{deployment_id}/pause, while `Unpause` uses `BetaDeploymentUnpauseParams` and posts to /v1/deployments/{deployment_id}/unpause.

```go
dep, err = client.Beta.Deployments.Pause(ctx, deploymentID, pauseParams)
dep, err = client.Beta.Deployments.Unpause(ctx, deploymentID, unpauseParams)
```